A federation rule with `oauth_scope: org:admin` is what gives automated workloads, such as CI jobs, OAuth access to Anthropic's Admin API through workload identity federation. The rule targets a service account whose `organization_role` is `admin`. A human has to create this particular rule in the Claude Console. With it in place, the workload has no need for an interactive login, and it shouldn't use one.